# Troubleshooting: A Managed Agents Deployment Isn't Running as Expected

**Applies to:** deployments created with `POST /v1/deployments` in the beta Managed Agents part of the Claude API. A deployment is a configured instance of an agent, bound to an environment, credentials, initial events and an optional schedule. Its `BetaManagedAgentsDeployment` object holds most of what you need for a diagnosis.

**Look at `paused_reason` first.** The field is non-null exactly when `status` is `paused`, so a null value rules out a pause. Type `manual` means that the caller invoked the pause endpoint on the deployment. Type `error` means that a scheduled fire recorded a failed run whose error auto-pauses the deployment, and the nested `error` object identifies the cause. This value reports that the deployment's environment was archived:

```json
{
  "paused_reason": {
    "type": "error",
    "error": {"type": "environment_archived_error"}
  }
}
```

**Check `archived_at`.** Null means the deployment is not archived. A date-time value records when it was archived.

**Reread the cron expression if runs happen at surprising times.** `schedule.expression` has five POSIX fields in the order minute, hour, day-of-month, month, day-of-week. For example, `"0 9 * * 1-5"` means weekdays at 9am. Day-of-week runs from 0 to 7, and both 0 and 7 stand for Sunday. Expressions borrowed from extended cron dialects aren't supported: that covers seconds and year fields, the special characters L, W, # and ?, and predefined shortcuts such as `@daily`.

**Confirm which agent version is in use.** The object's `agent` field is a reference made of `type: "agent"`, `id` and `version`. It is resolved to a concrete version, so compare that number with the version you meant to deploy.